**Malicious `inputResponses` and server load (MCP SEP-2322)**

`inputResponses`, the object holding a client's answers to a server's input requests, can be abused. Model Context Protocol SEP-2322 (Multi Round-Trip Requests, Final, created 2026-02-03) notes that a malicious client could deliberately send incorrect information in it, making the server request the same data repeatedly and generating load. The SEP does not consider this a new concern, since malformed requests could already produce load. Server implementors can defend with standard techniques such as rate limiting and throttling. Authoritative requirements are in the current specification.